`authentication_error` with status `401` is how Workload Identity Federation (WIF) on Claude Platform reports every denied assertion, the assertion being the JWT sent for exchange. Its message is always `Authentication failed`, whichever check rejected the token. The opacity is deliberate, since errors that differed by cause would let a caller probe a federation rule's configuration. The real deny reason is recorded on the attempt's entry in the Claude Console's authentication history at `https://platform.claude.com/keys/workload-identity?tab=history`.